**Q: Which numbers belong in the final report of a measured Claude API latency search? We have results from the sweep, the combinations and the removal tests.**

The reported numbers come from the last step, a fresh pass that re-runs both chosen results. A pass runs a set of configurations interleaved over the same tasks, with the baseline (your current setup) included. The two results are the best at no more than today's cost and the best within the cost limit per task. Your sweep, combination and removal figures did their work in choosing those results and showing each change's share, but the final figures for the two results are the fresh ones. The user who owns the workload then makes the decision on the basis of that pass.